Two tickets land on the same afternoon at a concert-ticketing platform: an intern is becoming a full engineer who must manage API keys, and a departing freelancer should lose access. The ops lead wants both handled by script rather than by clicking around.

Anthropic's Admin API handles each in one Python SDK call. `client.organization.users.update` changes a member's organization role, and `client.organization.users.remove` takes a member out of the organization. In Claude Console, the `developer` role can use playground and manage API keys.

```python
client = anthropic.Anthropic()

user = client.organization.users.update("user_...", role="developer")
print(f"role: {user.role}")

removed_user = client.organization.users.remove("user_...")
print(f"id: {removed_user.id}")
```

Each call takes that person's user ID. In a Claude Console organization, run them with an `org:admin` access token in `ANTHROPIC_AUTH_TOKEN` and `ANTHROPIC_API_KEY` unset, since the SDK sends the key when both are set. Claude Enterprise organizations follow the User management samples instead.